A beekeeping journal lets keepers discuss hive problems with Claude across a season. To preserve Claude's reasoning, the developer copies the readable explanation out of each response and pastes it into the next user message as a quotation.

The Claude API has a direct route. With thinking, which lets Claude reason before it answers, the response contains thinking blocks. These blocks come with summaries and signatures, and an application can send the blocks back to the API. The journal should save the blocks themselves with the conversation and return them on the next request.

The summary and the full thinking are different lengths, and that affects billing. Writing the summary has no charge, but a block that stays in the context is billed as input at the length of the full thinking. Whether an earlier block is kept depends on the Claude model.